**Could someone write out the full cleanup checklist for a stalled turn? I have no token and plan to follow up with a normal user message.**

With Resumable Messages (a Claude API beta, header `resumption-2026-10-08`), you prepare the unfinished turn in four steps before sending:

1. Open the `user` message with one `tool_result` per `tool_use` block, leaving out skipped calls. If the turn ended in a refusal, don't run the calls, and send error results.
2. Delete any `server_tool_use` or `mcp_tool_use` block that lacks a result, unless it was skipped.
3. Delete any `connector_text` block that isn't followed by a tool call or a `fallback` block.
4. If Claude should see the unfinished text, copy it into a `text` block that closes the `assistant` message.